An organization that wants the Claude API to send OpenTelemetry spans to its own collector first has to register that collector as a destination. Registration produces a record with an ID beginning `tdst_`, returned as a `BetaTelemetryDestination` object marked `type: "telemetry_destination"`. The call that does this sits among the beta organization endpoints and is named Create a Telemetry Destination: a POST request to `/v1/organizations/telemetry_destinations`.